**Annotated Template: The Review Body in claude-cookbooks' `review-pr-ci`**

The `review-pr-ci` slash command in the anthropics/claude-cookbooks repository reviews a pull request and posts the review to GitHub. It prescribes this layout for the review body:

```markdown
## PR Review

**Recommendation**: APPROVE | REQUEST_CHANGES | COMMENT

### Summary
[1-2 sentence overview of what this PR does]

<details>
<summary>Actionable Feedback (N items)</summary>

- [ ] `file.py:42` - Description of issue or required change
- [ ] General: Description of non-file-specific feedback

</details>

<details>
<summary>Detailed Review</summary>

### Code Quality
### Security
### Suggestions
### Positive Notes

</details>
```

The block above is abridged. At the top sit the "PR Review" heading, a Recommendation naming one of three outcomes, and a Summary of one or two sentences. Two collapsible `<details>` sections come next.

The first, "Actionable Feedback (N items)", lists specific items that need attention. The command's guidelines call for checkboxes here so that authors can track what they have addressed.

The second, "Detailed Review", has four subsections. Code Quality covers code patterns, readability and maintainability. Security holds any security considerations or concerns. Suggestions lists optional improvements that aren't blocking, and Positive Notes records specifically what was done well.

The guidelines also say to keep the summary and actionable feedback visible, and to place detailed analysis in the collapsed "Detailed Review" section to reduce noise.

Jupyter notebooks get their own rule for pointing at a location. Claude is told to reference a code snippet instead of a cell number, as in "in cell with `data = pd.read_csv(...)`".